**Access to self-hosted Claude Managed Agents**

Self-hosted Claude Managed Agents is available on request, and the request goes to your Anthropic account team. Some developers don't need to ask, because they already belong to a Claude Console organization that has been granted access. In that case, sign in to the Claude Console at https://platform.claude.com and switch to the organization that holds the access.